**Number entry in the Claude for Government Admin Console**

The Claude for Government Admin Console became stricter about numbers in release 2026.11.10.1, a breaking change. In settings, seats, and seat tiers it was changed to accept only plain numbers:

```text
1000   accepted
1e3    not accepted
```

It also began showing an error under any number that is out of range, including one saved earlier. An error on an already saved number changes nothing for members.